**Q: I assumed the top people in MCP governance all vote as equals, so a Lead Maintainer is just one more vote among the Core Maintainers. Right?**

That isn't how the Model Context Protocol project defines the role. SEP-2148, the MCP Contributor Ladder created 2026-01-15, gives a Lead Maintainer three privileges that set the role apart. A Lead Maintainer can act alone where Core Maintainers require multiple approvals, holds veto authority over any decision, and can appoint a successor.

Core Maintainers are the group with final decision-making authority for MCP's technical direction, but the Lead Maintainer's veto applies to any decision, which includes theirs. Lead Maintainers hold ultimate authority over the project's direction and governance.